Which model is in the driver's seat? That question separates the two ways of combining Claude models. If the smaller model drives the task and reaches up to a frontier model only when it needs help, the design is called an advisor, and the smaller model is known as the executor. If the frontier model stays in charge and passes the bulk work down to other models, the design is called an orchestrator.